**Q: What kinds of procedures can be listed as efficacy assessments in the FDA protocol template from the clinical-trial-protocol skill?**

Section 8.1 of the template in anthropics/healthcare names six categories that may be listed and described, as applicable. The first three are physical examination, radiographic or other imaging assessments, and biological specimen collection with laboratory evaluations. Next come special assays or procedures, for which the template cites immunology assays, pharmacokinetic studies, flow cytometry assays, microarray and DNA sequencing. The fifth is administering questionnaires or other instruments for patient-reported outcomes, a daily diary being its example. The last category is procedures completed during the study as part of the regular standard of clinical care.